**Summary message or one alert per SKU: two batch cases in StockPilot**

The notify-templates skill for StockPilot, the inventory agent in Anthropic's cwc-workshops repository, distinguishes two situations in which many SKUs need reporting. In both, messages are written to the outbox file `/mnt/user/sinks/outbox.jsonl`.

| | Sweep or daily check | Explicit per-SKU request |
|---|---|---|
| Messages | One summary notification | One alert for each SKU |
| Content | The actioned SKUs and any deferred ones | The low-stock template, filled once per SKU |
| Sending | Once, at the end | All lines in one Bash command |

A sweep gets a newly composed single message because the skill's low-stock template, which describes one SKU's stock level, is meant for a single-SKU task. The second column applies only when the task asks for it, as in "send a personalized alert for each of the top 10". For that case the skill sketches a Python loop over rows from `batch_days_of_cover.py`:

```bash
python -c '
import json
rows = [...top-10 from batch_days_of_cover.py...]
with open("/mnt/user/sinks/outbox.jsonl", "a") as f:
    for r in rows:
        f.write(json.dumps({"channel": "ops", "sku": r["sku"],
                            "message": f":warning: Low stock — {r[\"sku\"]} ..."}) + "\n")
'
```

Calling `send_slack_alert`, or any subagent, once per SKU is ruled out, since that spends N model round-trips on template-filling.

After a batch is sent, Claude's final response is meant to be a brief confirmation such as "✓ 10 alerts sent to ops — see outbox", together with a compact table of SKU, on-hand quantity and days of cover. The full alert text is left out of the reply because the outbox already contains it.